**Running sessions in a self-hosted sandbox without hand-written polling**

A developer who wants Claude API sessions to run in a self-hosted sandbox environment does not have to write a loop that fetches work from the environment's queue. Orchestration is handled by the pre-built environment worker that comes with the SDKs and CLI, which makes the necessary requests by itself. Those requests go to the environment work endpoints, including the beta route `GET /v1/environments/{environment_id}/work/poll`, known as Poll for Work. Anthropic describes these endpoints purely as a reference.